Thirty days of daily usage data pulled in seconds is what KERNEL reports its agent can do. Usage on its browser infrastructure can surge quickly, often right after a customer deploys, so the agent flags surges in real time and helps staff check with customers whether they are intended. It reaches the usage and conversation databases through environment variables in Claude Managed Agents vaults.